`write-email-campaign` is one of the skills in the Email Marketing for GoHighLevel plugin, listed in the Claude marketplace. It writes a newsletter, an announcement or an offer email, producing subject lines, preview text and the body. The skill then shows the email as it looks in the inbox, and once the email has been approved, it saves it as a draft campaign in GoHighLevel.